`default matcher key: plugin` is a note that can appear on a `hooks:` line in the output of `claude plugin validate`, the Claude Code command that shows what a mod (a plugin running code inside Claude Code) can do. The note applies to the hook printed before it and means that hook skips other mods' controls and drawings. Here it follows the `ui.render{component=Pane}` hook:

```text
  ❯ ./register.js hooks: session.start, tool.call, ui.render{component=Pane} (default matcher key: plugin)
```